The Workspaces page in the Claude Console shows which bucket receives readable Transcripts and Safety Cases for an Enterprise Frontier Safeguards workspace on Claude Platform on AWS (EFS is in beta). Select the workspace, find **Data retention**, and read **Cases, transcripts**. It should name the same bucket that you picked under **Safety Case and Transcript storage**. When it is missing, or when it names some other bucket, contact your Anthropic account team and hold real traffic until you have.